# How to connect a Google Cloud token entry of the self-hosted Agent Proxy on claude.ai

The self-hosted Agent Proxy can create tokens as its own Google Cloud identity and add them to sessions' requests. Two entry kinds in the proxy's secrets file do this, and the file may hold one of each:

```yaml
gcp-access:
  identity: gcp_access_token
  allowed_hosts: [storage.googleapis.com, bigquery.googleapis.com]
  scopes: [https://www.googleapis.com/auth/cloud-platform]
gcp-id:
  identity: gcp_id_token
  allowed_hosts: [example.com]
```

Each entry needs a matching credential on claude.ai. To save one, you need permission to manage your whole organization, and one of your self-hosted environments needs an Agent Proxy key that isn't revoked or expired.

1. Restart the proxy after adding or changing the entry.
2. Add a new custom connector to a Claude Tag bundle.
3. Type the entry's hosts into **Allowed websites**.
4. Open **Credential type** and pick the matching type from the **Self-hosted agent proxy** group.
5. Complete that type's field and click **Connect**.

For `gcp_access_token`, pick **GCP workload identity access token**. When the entry has a `scopes` list, put only scopes from that list in **OAuth scopes (optional)**. An empty field means the default scope, `https://www.googleapis.com/auth/cloud-platform`, so leave it empty only if the entry allows that scope. The `gcp-access` entry above does.

For `gcp_id_token`, pick **GCP workload identity IAP**. In **Audience**, enter the audience that your service expects, or leave it blank to use the first host's URL. That single audience goes to every host. Add it to the entry's `audiences` field for any host whose URL differs from the audience, and for any host that already has audiences listed.